Task size is the first guide to how many thinking tokens to offer an earlier Claude model like Claude Opus 4.5. A brief task can start at about 1,024, while a complex one deserves 16,000 or higher as a first try, adjusted after you review the output. Bigger numbers permit more reasoning at the cost of slower responses and shrinking gains. The number being tuned is `budget_tokens`, the budget of the Messages API's deprecated extended thinking mode.